**Renaming a field that client and server code both use**

Some jobs cannot be finished inside one codebase, for example renaming a field that appears in a frontend repository and in a backend repository. Claude Managed Agents (beta) lets one session mount multiple GitHub repositories for such work. Every repository gets its own address, its own mount location and its own token setting. In Java, that means a separate `BetaManagedAgentsGitHubRepositoryResourceParams` for each.

```java
var resources = List.of(
    SessionCreateParams.Resource.ofGitHubRepository(BetaManagedAgentsGitHubRepositoryResourceParams.builder()
        .url("https://github.com/org/frontend")
        .mountPath("/workspace/frontend")
        .authorizationToken("ghp_your_github_token")
        .build()),
    SessionCreateParams.Resource.ofGitHubRepository(BetaManagedAgentsGitHubRepositoryResourceParams.builder()
        .url("https://github.com/org/backend")
        .mountPath("/workspace/backend")
        .authorizationToken("ghp_your_github_token")
        .build()));
```